**Q: Adding a certificate to an MCP tunnel in the Claude API: which method, which path?**

Send a POST to the tunnel's certificates collection. The operation is called Create Tunnel Certificate, and it belongs to the Claude API's beta organization Tunnel Certificates endpoints under MCP tunnels:

```
POST /v1/organizations/tunnels/{tunnel_id}/certificates
```

Replace `{tunnel_id}` with the ID of the tunnel the certificate is for. The path stops at `certificates` and has no `{certificate_id}` segment. Create Tunnel Certificate is marked deprecated, as are the other three Tunnel Certificates operations (list, get and archive). The same path with GET instead of POST is a different operation, List Tunnel Certificates, so the HTTP method decides which one you call.